The night before a board meeting, a startup's finance lead has her presentation open with Claude for PowerPoint. A colleague mentioned a ready-made command with "deck" in its name, but she has only ever typed full requests into the chat and doesn't know how to launch it.

The command is `/deck-check`, an example of a Skill, which is a reusable task recipe. To invoke it directly, she types `/` in the Claude sidebar, which lists the Skills available for PowerPoint, and then selects `/deck-check`.

The list leaves out Skills that aren't relevant to the current app. Skills enabled in her Claude settings are available when she signs in directly with her Claude account; through a third-party platform, the available ones are built-in, admin-provided, and uploaded skills. Claude also applies relevant Skills automatically based on what she is doing.